# Design note: when SSH Code sessions in Claude Desktop on 3P need a launcher

A team that runs Code sessions over SSH with AWS credentials has to know whether the sessions can sign in from AWS files on the host or need a launcher. Three managed-configuration keys settle the question.

**Folder location.** `inferenceBedrockAwsDir` is the folder that holds AWS config and credentials, and it defaults to `~/.aws` when no bearer token is set. Sessions over SSH read their AWS files from the same folder under the user's home folder on the host. A setting of `~/claude-aws` therefore leads to `claude-aws` in the remote home folder. A folder outside the home folder on the local computer, such as `/opt/aws`, means the sessions need a launcher.

**Profile name.** `inferenceBedrockProfile` is the AWS named profile for inference credentials, and sessions on a Linux or macOS host use the host's profile of that name. Leaving the key unset selects the `default` profile. That profile is never read from `~/.aws`, so an unset profile combined with that folder also calls for a launcher.

**Precedence.** When `claudeCodeProcessWrapperEnabled` is on, a host's launcher leads, ahead of the named profile.

| Profile key | AWS folder | Launcher needed |
| - | - | - |
| Set | Inside the home folder | No |
| Unset | Inside the home folder, not `~/.aws` | No, `default` is used |
| Unset | `~/.aws` | Yes |
| Set or unset | Outside the home folder | Yes |